`"drop_block"`, a value of the beta setting `thinking.block_binding.prefix_mismatch_behavior` (header `thinking-binding-controls-2026-08-01`), has the Messages API discard invalidated thinking blocks, and it can increase output tokens on Claude Fable 5.2. Anthropic tested the worst case, with earlier thinking dropped on every turn, and the model thought again and produced more output tokens. How large the increase is depends on how frequently the harness edits earlier turns, so developers should measure their own tasks before depending on it.